**Q: I'd like to watch which regions Claude zooms into while the run is going. How do I set up the runner and log each tool call?**

Iterate over the runner. The Claude Cookbook zoom-tool notebook creates it with the Anthropic Python SDK's beta `tool_runner`, passing `max_tokens=8192` and `max_iterations=20`, then loops with `for message in runner:`. Tool calls are the content blocks whose `type` is `"tool_use"`, and each has a `name` and an `input`.

```python
runner = client.beta.messages.tool_runner(
    model=model,
    max_tokens=8192,
    tools=[zoom],
    messages=messages,
    max_iterations=20,
)
for message in runner:
    called = [block for block in message.content if block.type == "tool_use"]
    for block in called:
        print(f"[Tool] {block.name}({block.input})")
```

`zoom` is the notebook's `@beta_tool` function that crops and magnifies a region, so each printed line shows the tool name and the coordinates requested.